**We've put a lot of work into locking down the AI agents we deploy. Is that most of the job?**

Anthropic's Zero Trust for AI agents guide counts it as only half. The other half is running security operations fast enough to contend with attackers who are themselves accelerated by AI. The guide gives two reasons. When exploits appear within hours of a patch, a response process that takes days is too slow. And agentic adversaries might attack hundreds or thousands of systems in the time a human needs to review a single alert. Hardened agents therefore have to be matched by detection and response that can keep pace with those attackers.